**Q: How many dimensions does an LLM embedding have? I heard it's always 4,096, Claude included.**

There's no universal number. An embedding is the multi-dimensional score a language model assigns to each token (a chunk of text with a numerical ID), and in an LLM it has thousands of dimensions. The exact count varies by model. The figure 4,096 is a common size in open-weight models, so it is a typical example for that group and not a rule to apply to Claude or every other model. An illustrative 4,096-dimension embedding for "cat" is a long list of unlabeled numbers:

```
"cat" = [ 0.031, -0.184, 0.772, …, -0.094 ]
```

More dimensions allow more distinctions. Adding a "dangerous" axis to a toy cute-and-big system, for instance, might help separate a tiger from a kitten.